**I'm new to Claude Tag. When people talk about a Bundle's "contents," what do they mean, and can I script changes to all of it?**

Five things make up the contents of a Claude Tag Bundle: its instructions, its repositories, its plugins, its credentials, and its domain entries.

Whether you can script changes depends on the Bundle. The Claude Tag API is a beta for Claude Enterprise organizations only, and for some Bundles it can't change the contents; those edits happen only in claude.ai. The on-call Bundle is one case, and Bundles that Claude Tag manages for itself are another. When you hit such a Bundle, ask someone who is able to change it in claude.ai, such as an organization owner or a Claude Tag admin.